The documentation of `anthropic_beta_tunnel_certificate`, a data source in the public-beta Anthropic Terraform provider, sets a limit on how many CA certificates a tunnel carries. A tunnel holds at most two certificates that are not archived. The reason it gives is replacement: having room for two lets one certificate take over from the other without a gap. Archived certificates do not count toward the two.